The same request body can think one level deeper after its model ID changes from `claude-opus-5-5` to `claude-fable-5-2`. The request succeeds, so the shift appears only in cost, latency and results. Re-baseline cost and latency, rerun the sweep across levels on your own evals, and look over carried-over skills, system prompts and other instructions. The cause is a different default, `high` on Claude Fable 5.2 versus `medium` on Claude Opus 5.5, for a parameter worth setting explicitly: `effort`.